**How are the multi-word Admin API resources spelled in Anthropic's TypeScript SDK? The REST paths use underscores, like `service_accounts`.**

They are camelCase in TypeScript. Under `client.beta.organization`, the accessor for the Admin API (organization management), you write:

| Resource | Python spelling | TypeScript spelling |
| --- | --- | --- |
| API keys | `api_keys` | `apiKeys` |
| Rate limits | `rate_limits` | `rateLimits` |
| Service accounts | `service_accounts` | `serviceAccounts` |
| External keys (customer-managed encryption) | `external_keys` | `externalKeys` |

So the service account accessor is `client.beta.organization.serviceAccounts`. The correct spelling is not enough for that resource, though: service account endpoints reject API keys and require an `org:admin` OAuth token. These accessors exist in SDK releases from August 26, 2026 on.